# Worked example: a basket handle on an unauthenticated MCP server

A demo store exposes a Model Context Protocol (MCP) server with no authentication. Following SEP-2567 (created 2026-03-11, Final), which removes sessions, its `create_basket()` tool returns a `basket_id` that the model passes to `add_item(basket_id, ...)`. That ID is an explicit state handle. How should the author design it?

**Step 1: trace where the handle goes.** It arrives in a tool result, so it lands in the chat log. It may be handed to a subagent in a prompt, copied to a paste buffer, or seen on another user's screen. Session IDs did not reach those places, and this exposure is the SEP's chief security consideration.

**Step 2: judge whether the risk is new.** It is a wider surface for an existing class of problem. The SEP cited the MCP Python SDK, whose stateful session manager routed on `Mcp-Session-Id` with no comparison between the request's authenticated identity and the session's creator. A leaked session ID therefore let any other authenticated principal take over. Validating `(id, auth_context)` per call is the remedy for both kinds of ID, but this server has no auth context to check.

**Step 3: treat the handle as a capability token.** A counter or a value built from a timestamp is ruled out, because handles must never derive from predictable inputs. The author uses a cryptographically secure random source with at least 128 bits of entropy, encoded as 22 or more characters of URL-safe base64.

**Step 4: bound the lifetime.** An exposed handle grants access for as long as it lives, like an "anyone with the link" URL or a password-reset token. The author sizes the expiry accordingly.

None of these steps is mandated by the protocol. They are guidance, since MCP itself has no notion of a handle to enforce them on.